**Code review: summarizing a Get Skill Usage response in Python**

The function below processes parsed JSON from the Claude API's `GET /v1/organizations/analytics/skills` (Claude Enterprise plan, key with the `read:analytics` scope). The request used a date range.

```python
def summarize(body):
    out = {}
    for row in body["data"]:
        unified = row["chat_cowork_unified_metrics"]
        chats = unified["chat"]["distinct_conversation_skill_used_count"]
        excel = row["office_metrics"]["excel"]["distinct_session_skill_used_count"]
        out[row["skill_display_name"]] = (int(chats), int(excel))
    return out
```

**Missing object.** `chat_cowork_unified_metrics` covers skill use recorded while members had Chat and Cowork unified (Cowork's features inside claude.ai chat) turned on, divided into `chat` conversations and Cowork `sessions`. The response omits it where that feature is not available, and its type also allows null. Use `row.get(...)` and test the result.

**Null counts.** Both `int()` calls can fail. The unified `chat` count measures the same thing as `chat_metrics.distinct_conversation_skill_used_count`, and the unified `sessions` count mirrors `cowork_metrics.distinct_session_skill_used_count`. Each is null where a distinct count cannot be computed. The Excel value, a count of distinct Office Agent sessions in which the skill was used, is likewise null on such aggregated rows.

**False precision.** In date-range mode all of these counts are approximate, with typical error under 2%, so the output should mark them as estimates.

**Unsafe key.** `skill_display_name` is often null: for Anthropic-provided plugin skills, for an organization skill or plugin whose name can no longer be found (one since deleted, say), when `skill_name` is already a display name, when display-name resolution is not enabled for the organization, and for most members' own skills. Those rows would overwrite each other under `None`. Key on `skill_name`.

**One page only.** The function ignores `body["next_page"]`, an opaque cursor. Any non-null value means further results exist.